The admin screen of a podcast-editing service shows a table of customers' connected accounts, and a producer who disconnected her storage provider last week has vanished from it. The developer suspects data loss. The service runs on Claude Managed Agents (beta, header `managed-agents-2026-04-01`) and keeps those logins in vaults. A vault is the collection of third-party credentials associated with one end user.

If her credential was archived rather than deleted, the row is hidden by a default. Listing vaults or credentials leaves archived records out unless the request passes `include_archived=true`. Adding that parameter brings archived entries back into the results. A deleted record would not return, because deletion keeps nothing.

The table code should also expect results in pages, ordered newest first, so it has to keep paging to reach older accounts.